When an SAPUI5 or OpenUI5 application needs a targeted fix and not the full five-phase modernization, a single skill can be called on its own. Skills suggested for this use include `/modernize-test-starter`, `/fix-csp-compliance`, `/fix-js-globals` and `/fix-deprecated-controls`. They come from UI5 Modernization, a plugin in the claude.com marketplace that needs a project with `ui5.yaml` and a clean git working directory.